**You choose the name, the platform assigns the domain**

A domain shaped like `abcd1234.tunnel.anthropic.com` arrives without any input from you, while the name is something you must type. Pick a name that teammates will recognize, since it is what appears in the tunnel list, the detail page, and the picker used to add MCP servers to an agent. Both come out of the creation flow for MCP tunnels (research preview on Claude Platform): click **New tunnel** in the Claude Console, enter the name, and click **Create tunnel**.